Assembly instructions printed by a furniture retailer's in-store terminal occasionally stop before the last step. The PHP code streams them from Claude and sends them to the printer as soon as its loop exits, treating the end of the loop as the end of the answer.

A stream from the Anthropic PHP SDK can end before the message is finished. `MessageAccumulator`, the helper that builds the full message from events, reports this through `isComplete()`. The guard belongs after the loop and before `message()`:

```php
$accumulator = MessageAccumulator::forMessages();
foreach ($stream as $event) {
    $accumulator->accumulate($event);
}
if (!$accumulator->isComplete()) {
    throw new RuntimeException('The stream ended early');
}
$message = $accumulator->message();
```

With the exception thrown first, a partial result never reaches the printer. The class is imported with `use Anthropic\Lib\Streaming\MessageAccumulator;`, and streams from `$client->beta->messages` use `forBetaMessages()`.